**How to prepare a machine for its first Claude Platform on AWS call**

These steps ready a development machine to call the Claude API through Claude Platform on AWS, the service that Anthropic operates and AWS authenticates and bills. They use Signature Version 4 (SigV4), the method that signs requests with AWS credentials.

1. **Confirm the prerequisites.** You need an active AWS account subscribed to Claude Platform on AWS, an installed and configured AWS CLI, outbound web identity federation enabled on the account, a workspace ID, and IAM permission to call the API.

2. **Test your credentials.** SigV4 uses AWS credentials set up by a method that the SDK supports. The AWS default credential provider chain covers environment variables, `~/.aws/credentials`, `~/.aws/config`, web identity, ECS container credentials and the EC2 instance metadata service. Check that yours work:

```bash
aws sts get-caller-identity
```

3. **Turn on federation.** This account-level setting lets the gateway mint a token for Anthropic. Enable it once for each account, then verify it. The second command also returns the issuer URL. If the first answers `[ERROR] (FeatureEnabled) ... already enabled`, move on.

```bash
aws iam enable-outbound-web-identity-federation
aws iam get-outbound-web-identity-federation-info
```

4. **Find the workspace.** You create a workspace in the AWS Console once account setup is complete, and it is bound to one AWS region. Its ID is listed under **Workspaces** in the Claude Console and on the AWS Console service page.

5. **Export the ID and region.** SDK clients read both variables automatically. Substitute your own workspace ID and that workspace's region.

```bash
export ANTHROPIC_AWS_WORKSPACE_ID='wrkspc_01AbCdEf23GhIj'
export AWS_REGION='us-west-2'
```